`.AsAny()` is the Anthropic Go SDK method that turns a content block from a Claude response into its concrete type. A response's `message.Content` holds blocks of different kinds, so reading the text means looping over them and asserting `anthropic.TextBlock`:

```go
for _, block := range message.Content {
	if textBlock, ok := block.AsAny().(anthropic.TextBlock); ok {
		fmt.Println(textBlock.Text)
	}
}
```

The same method also works in a type switch, `block.AsAny().(type)`, with cases for variants like `anthropic.TextBlock` and `anthropic.ToolUseBlock`.